**Diagnosing an unexplained stdio connection failure in the MCP Inspector**

If a stdio MCP server will not connect and nothing on screen explains why, start with what the server process wrote to `stderr`, since that stream is where most stdio servers put their diagnostics. The MCP Inspector captures it for the process it spawned. Web users find the output under the **Console** tab, and users of the TUI (the terminal interface) press `o` to reach their Console tab.